**Change request: switch the report-writing agent from Claude Opus 5.6 to Claude Fable 5.2**

**Current model:** Claude Opus 5.6, `claude-opus-5-6`
**Proposed model:** Claude Fable 5.2, `claude-fable-5-2`

**What the agent does.** It researches a market over many steps and produces a finished slide deck.

**Does the workload fit?** Yes. Fable 5.2 is designed for demanding reasoning and long-horizon agentic work, and it is the suggested start when a project needs the highest available capability. Typical cases are multistep deep research, agent sessions lasting hours, and analysis taken all the way to a completed document, spreadsheet, or deck.

**Evidence required.** This project began on Opus 5.6, as most Claude Platform workloads do, because that model is built for long-running agentic coding and knowledge work. On that path, the trigger for moving to Fable 5.2, Anthropic's most capable model open to all customers, is specific: evals that still fall short on demanding reasoning or long-horizon agentic work at `xhigh` or `max` effort. Effort is the parameter that trades intelligence for speed and cost. Attach results from one of those levels.

**Pre-switch checklist**

- [ ] Migration guides reviewed for the breaking changes in Fable 5.2, because existing code is moving.
- [ ] If the organization has a zero data retention (ZDR) arrangement, the model's data retention requirements checked before use.

Both items apply equally when adopting Opus 5.6 or Claude Mythos 5.2.

**What stays the same.** Adaptive thinking is always on in Opus 5.6 and Fable 5.2. That is also true of Mythos 5.2 (`claude-mythos-5-2`), which is limited to organizations verified through Anthropic's verification programs.